**Q: What are the minimum steps in Python to go from a class definition to an API-shaped answer from Claude?**

There are three, all using structured outputs, the Claude Platform feature that makes a response follow a JSON schema. Define the body as a Pydantic `BaseModel`, call `client.messages.parse` with that class, then read `parsed_output`.

```python
from pydantic import BaseModel

client = Anthropic()


class APIResponse(BaseModel):
    status: str
    message: str


response = client.messages.parse(
    model="claude-opus-5-6",
    max_tokens=1024,
    output_format=APIResponse,
    messages=[
        {
            "role": "user",
            "content": "Write an API response: the order was saved.",
        }
    ],
)

print(response.parsed_output)
```

The example uses the Anthropic Python SDK with `claude-opus-5-6` and a `max_tokens` of 1024. `APIResponse` supplies the shape, the user message supplies the situation, and `response.parsed_output` holds the result.